**Review notes on a draft operating plan for a new MCP working group**

A prospective Lead of a Model Context Protocol (MCP) working group circulated a draft plan. Each quoted line conflicts with the operating rules that every MCP group follows and that a charter cannot override.

*"Monthly planning call for our company's engineers, announced three days ahead."* A monthly rhythm is fine, since Leads set frequency, format and duration. The call must, however, be open to all community participants, and it must appear on meet.modelcontextprotocol.io 7 days or more in advance.

*"Agenda shared privately; notes within a week."* The agenda must be public and must link Project Policies. It, or a link to it, should be posted beforehand as a GitHub Discussion in the Meeting Notes category, and notes are due in that same discussion within 48 hours. Meetings fall under the Code of Conduct and the Antitrust Policy, whose Conduct of Meetings section requires agendas and minutes.

*"Leads appoint WG Members after one month."* The tier requires sustained participation over 3 months with code, specification text, reviews or documentation, a nomination from an existing WG Member or Lead, and 7 days without objection from the Leads, Core Maintainers or Lead Maintainers.

*"Only a Lead can call a formal vote."* A vote is also triggered when three or more WG Members request one, or when a WG Member blocks during the lazy consensus period.

*"Leads revise decision rights as needed."* Those rights live in the charter's Authority and Decision Rights table, which is approved with the charter and changed through charter amendment.

*"The group rules on whether a topic fits its charter."* Scope disputes should go straight to Core Maintainers, as should authority disputes, cross-group conflicts, conduct concerns, and membership or participation disputes. In-scope technical and design disagreements are resolved in the group first.